Oyelaran leads a small platform team whose public API is getting hammered by a few heavy clients. He knows that he wants rate limiting, yet he has put off opening Claude Code because he hasn't decided how it should work.

He doesn't have to work it all out before prompting. Claude Code can interview him:

```text
I want to add rate limiting to the public API but haven't thought it through yet. Interview me until you could write the spec, then write it to SPEC.md.
```

Claude responds with multiple-choice questions about the parts he hasn't pinned down, such as per-user versus per-key limits, what happens to requests over the limit, and what is out of scope. It keeps asking until his answers add up to a spec, which the prompt tells it to write to `SPEC.md`.